**Q: I always wrap env values in quotes. My `.env` exists, it's in the repo root, and the Agent SDK workshop agent still can't find my API key. Are quotes a problem?**

Yes, remove them. In Anthropic's anthropics/agent-sdk-workshop repository, the key line in `.env` must be written exactly in this form, with your own key in place of the `sk-ant-...` placeholder:

```
ANTHROPIC_API_KEY=sk-ant-...
```

Use no quotes and leave no trailing spaces. Otherwise the agent can report "ANTHROPIC_API_KEY is not set" even though the file exists in the right place. Trailing spaces are invisible in most editors, so move the cursor to the end of the line to look for them. Afterwards, `./workshop check` verifies the key.